**How much has the loop used so far?**

Where cost is a guardrail on tuning a Claude-powered app against an eval, this question gets a fresh answer each round, and the answer is compared with the agreed budget ceiling. Adding up the `results.jsonl` files gives only part of it. Attempts that failed are logged in `errors.jsonl`, and whatever usage was billed on them has to be included. The sum of the two is the hill-climbing loop's cumulative spend.